**Q: Does Claude Code tell me anywhere when it's skipping hooks in a mod I installed?**

Often, on v2.1.299 or later. When the built-in guard (`sec-default@builtin`, which loads ahead of user-installed mods) passes over your mod's hooks on events such as `classic.Stop`, a note appears in the plugin's details and in the **Errors** tab of `/plugin`. It names each such hook as the mod registered it:

```text
Its hooks on classic.Stop, prompt.section do not run here: where an organization manages Claude Code, these events pass over the plugins you install
Only a plugin that counts as your organization's own runs hooks on these events. An administrator sets that up in managed settings
```

Some skipped cases produce no note, such as `tool.describe` on the descriptions of your organization's tools.